**Q: We're planning a move to Claude Platform on AWS, and our app leans on system messages added mid-chat. We use a Claude Mythos model for that today. What can we pick over there?**

Plan on a different model family, because no Claude Mythos model is listed for mid-conversation system messages on Claude Platform on AWS. These are the `role: "system"` entries you append within `messages` to add instructions without editing the top-level `system` field.

The ten supported models on that platform are Claude Fable 5.2, Claude Fable 5.1, Claude Fable 5, Claude Opus 5.6, Claude Opus 5.5, Claude Opus 5, Claude Opus 4.8, Claude Sonnet 5.6, Claude Sonnet 5.5 and Claude Haiku 5.5. That set holds for the Messages API and for Managed Agents alike.